An elevator-maintenance company tags fault reports with Claude Haiku 4.5. Routine reports get a quick answer with no reasoning and a tight length cap. Entrapment reports get a fixed token allowance for reasoning, called a thinking budget.

On Claude Sonnet 5.6, the effort setting takes over from both arrangements. Code from any model that ran without thinking moves to adaptive thinking at `low` effort:

```json
{
  "model": "claude-sonnet-5-6",
  "output_config": {"effort": "low"}
}
```

That routine path also needs a higher output limit, so the developer raises `max_tokens`. For the entrapment path, the thinking budget goes away and an effort level replaces it. The budget swap applies to code coming from Claude Sonnet 4.6, Claude Sonnet 4.5, Claude Sonnet 4, or Claude Haiku 4.5. Because the same level might yield a different amount of thinking across models, the developer compares several levels on real fault reports.